Every dental office, bakery and gym that uses Priya's website chatbot builder reaches the Claude API through her one organization. She worries that a single customer misusing its bot could bring a safety penalty down on all of them, and on her own internal usage as well.

User profiles on Claude Platform address this. A user profile represents one end customer, and it lets Anthropic distinguish that customer's API traffic from the traffic of her other customers and from her own. A safety enforcement action, such as a restriction or a ban, can then apply to that one user profile instead of her whole organization.

Priya doesn't have to tell Anthropic who the gym or the bakery is. Neither creating nor using a user profile requires identifying information about the end customer.